The client-letter skill in Anthropic's legal-clinic plugin (claude-for-legal repository) treats sending a letter to a client as a consequential action. Its gate is the supervision workflow described under the `## Supervision style` heading of the clinic's config file:

`~/.claude/plugins/config/claude-for-legal/legal-clinic/CLAUDE.md`

The Part 0 role check reinforces that gate by confirming that a licensed supervising attorney owns the clinic setup. Every letter clears review before it leaves the clinic.